A presentation designer at a bank opens a deck that Claude populated and checked, and she notices that a font has changed and a gradient looks off. She asks how this got through. The pitch-deck skill in Anthropic's anthropics/financial-services repository explains the gap. The skill uses LibreOffice for validation, and it warns that LibreOffice does not render PowerPoint files accurately: it mangles fonts, gradients, shape positions, text wrapping and some table formatting.

According to the skill, the validation loop catches structural issues, namely missing content, broken tables and retained placeholder formatting. It cannot catch font substitution, subtle alignment shifts or gradient problems. A slide that passes visual validation in LibreOffice may therefore still have issues in Microsoft PowerPoint. The two flaws that the designer found belong to the categories that the loop is unable to detect.